An engineering manager at a logistics software company has been saving his most capable AI model for only the toughest requests. He wonders whether a strong model could instead power every feature in the product.

Anthropic addresses this on its page for the webinar "Production-Grade Agents on Claude Sonnet 5: Live with Zed and ClickHouse." The page claims that Claude Sonnet 5 "brings top-tier intelligence to long-running, high-volume agent work." It also says the model has "a price-to-performance ratio that lets you run it across an entire product rather than reserving it for the hardest calls."

These statements are Anthropic's own description of Claude Sonnet 5. To see how two customers applied the idea, the manager can watch the on-demand session, where Zed and ClickHouse share how they put the model to work in production.